Tomás, a developer, has a release-process flowchart that Claude built as an artifact, meaning the diagram Claude produced in their conversation. Teammates want to edit it themselves, and he wants it inside the team's docs. His plan so far is to redraw it by hand.

A connector such as Mermaid Chart avoids the redraw. Using it, Claude can convert the artifact flowchart to the editable Mermaid.js format, generate a shareable, editable playground link, and provide the raw Mermaid code. Tomás can ask:

```text
Can you convert this artifact flowchart to Mermaid.js format using the Mermaid Chart connector? I'd like an editable playground link to share with my team and the raw Mermaid code so we can embed it in our docs or export to other platforms.
```

The link serves team collaboration, and the code is portable for embedding or exporting.